# Questions from contributors about someone else's MCP SEP

These answers concern a Specification Enhancement Proposal (SEP), the design document for a Model Context Protocol (MCP) feature or process, seen from the position of a contributor who did not write it.

**I maintain an SDK. Can I write the conformance scenario for a SEP I didn't author?**
Yes. The scenario, which lives in the MCP conformance repository, can come from the SEP author, an SDK maintainer or any other contributor.

**Who checks that work?**
Two parties do, with different jobs. The conformance repository's maintainers review your scenario PR for technical correctness. The SEP's sponsor, the Maintainer or Core Maintainer acting for the sponsoring group, confirms that the scenario exists and that the traceability file `sep-NNNN.yaml` covers every normative statement.

**Does every SEP need a scenario?**
No, so check before starting. Neither Process nor Informational SEPs need one to reach `final`. A Standards Track SEP is also exempt when it has no observable protocol behavior, as with an implementation-hardening recommendation, a documentation clarification or a schema annotation that does not change validation.

**The author has gone silent. Can I take the SEP over?**
Ownership may move to a new author when the original one cannot be reached or no longer has time for the proposal. The original author can choose to remain as co-author.

**The author is active, but I think the design is wrong. Is that grounds for a transfer?**
It is not. Your route is to write a competing SEP.

**The SEP was rejected. Is the idea finished?**
Two paths stay open. The proposal may be revised to address the recorded feedback and then resubmitted, or a competing SEP may be written in answer to it.